When several people decide on a deal together, a seller has questions about the group: who is missing, whom to approach first and next, how to equip a champion, how each member thinks, and where members will clash or agree. Mapping and managing that group of deciders is the purpose of the `buying-committee` skill, which comes with the Humantic AI plugin in the Claude marketplace.